**Q: Cost and speed worry me with multi-agent setups. Any tips for Claude Fable 5 specifically?**

Keep your subagents, the helper agents that take on delegated subtasks, long-lived. When a subagent retains its context from one subtask to the next, you save time and cost through cache reads, and you avoid bottlenecking on the slowest subagent. Claude Fable 5 also dispatches parallel subagents more readily than prior models, so plan to use them frequently. Pair that readiness with explicit guidance in your prompt about when delegation is appropriate, for example by telling Claude Fable 5 to delegate subtasks that are independent of one another.